**`CLAUDE_CODE_CLIENT_CERT`, `CLAUDE_CODE_CLIENT_KEY`, and `NODE_EXTRA_CA_CERTS`**

These three environment variables pass certificates to Claude Code as files. A corporate launcher that starts Claude Code for Claude Desktop on 3P inside its own macOS sandbox exports them where they apply. `CLAUDE_CODE_CLIENT_CERT` and `CLAUDE_CODE_CLIENT_KEY` are for a gateway that asks for a client certificate. `NODE_EXTRA_CA_CERTS` is for a gateway whose certificate authority is the organization's own. Because the commands that Claude runs can read the certificate files, the client certificate should belong to that device or that user alone.